The `session` envelope is the object that the Compliance API's remote session messages endpoint (Claude Enterprise only) embeds next to the paginated `data` array of messages and the `next_page` value. It describes the session, but three of its fields are always `null` on this endpoint: `user.email_address`, `started_by_user`, and `claude_project_id`. The remote session list endpoint supplies those values. By contrast, `scheduled_task_id` in the envelope matches what the list endpoint reports.